# Cost audit checklist: Claude Sonnet 5.5 coding sessions at `xhigh` or `max`

Work through these questions when coding sessions at the two highest effort levels of Claude Sonnet 5.5 use more time and tokens than planned. Effort is the main setting for how much the model thinks.

**1. Has anyone measured a quality gain at this level?** Thinking and replies run much longer at `xhigh` and `max`, so they are for work with a demonstrated benefit. You can't offset the length with `between_tools`, the setting that skips up-front thinking, because neither level accepts it.

**2. Does the transcript continue after the task is finished?** At these levels Claude Sonnet 5.5 can launch its own review and verification passes, sometimes through subagents when the harness offers them, and can fix related things it spotted. At `high` and below this is rare, so move routine work there.

**3. Is the thoroughness aimed at the task?** If the level stays, have the system prompt tell the model to:

- stop and report once the requested work is done and its checks pass;
- begin no extra review or hardening rounds on its own;
- launch reviewer subagents only if the user asked for a review;
- say at the end if a deeper review looks worthwhile.

Tested on coding tasks at `max`, such a prompt stopped reviewer subagents and saved about a third of session cost with quality unchanged. Some self-started rounds by the main agent will still occur, less often.

**4. Do diffs contain unrequested tests, docs, or small supporting files?** Claude Sonnet 5.5 adds convention-following extras at any effort, more at higher levels, while keeping the requested change near the ask. This paragraph reduces them and makes changes smaller at `xhigh` and `max`:

```text
When the work the user asked for is done and checked, stop and report. Don't add features, tests, files, docs, or refactors that weren't asked for. If you think one would help, mention it at the end instead of doing it.
```